**Troubleshooting production evals for a Claude application**

**The smoke eval fails after a prompt was shortened.** A smoke eval is the small set of cases run on each pull request. Read its comment for the failing cases, then look at the rules that were removed. In Claude Academy's August 2026 example, run on Claude Haiku 4.5, a pull request dropped a rule to return null when a report has no top risk and a rule to quote the risk's line before answering. The model then named a risk in two reports that had no risk section, and the score fell to 80% against an 88% threshold. The required check blocked the merge until the prompt was fixed, so customers never received the broken version.

**Live requests can't be scored because they have no expected answers.** Use an LLM judge, a second model that grades each answer against a rubric of written rules. It works from the input, Claude's answer and the rubric alone. Read a few answers yourself from time to time, because the judge needs a person's check as well.

**The nightly monitor alerts on ordinary ups and downs.** This monitor grades a sample of live traffic to catch drift, a slow drop in accuracy as real inputs change. Alert only when a night's score lands more than two standard deviations below the trailing baseline, the average of recent nights. A normal night moves less than that. Treat the figure as a starting point and tune it for your traffic.

**The judge finds failures that the full suite never shows.** Turn each answer marked incorrect into a case: write its expected answer and add it to the full suite. Cases taken from real failures keep the suite close to real use.